An intern joining a science museum's software team needs to learn how its Claude Platform organization is arranged. A colleague suggests handing over the Terraform state for the organization resources, reasoning that a file without secrets is harmless.

Half of that is right. With the Anthropic Terraform provider, which is in beta, state for organization resources holds no secrets. It does show which people and which service accounts can act in the organization. In plain text, it records:

* the layout of workspaces and service accounts
* federation issuers and rules
* encryption key identifiers, and OpenTelemetry destinations' endpoint URLs and header names
* members' names, emails and roles, if the configuration uses the `anthropic_organization_user` or `anthropic_organization_users` data source

The team checks whether either data source is in use, then decides whether the intern should see that map of who has access.